**Can readable Transcripts go to a different bucket than the sealed data?**

*The EFS settings have two storage selections, so I picked two buckets. It saved without an error. Am I good?*

Not necessarily, because a successful save doesn't prove delivery. In Enterprise Frontier Safeguards (EFS, in beta), **Sealed Safety Data storage** selects the bucket for prompts, responses and model reasoning encrypted in Anthropic's format. **Safety Case and Transcript storage** selects where Anthropic sends Safety Cases and Transcripts, the readable copies of a prompt and response, for your team. When a workspace uses both, choose the same bucket for each. A different bucket might not receive Transcripts and Safety Cases even though the save went through. Plan on one bucket, and change your selection so the two match.